**Getting plain-English answers from company systems**

Engineers often need answers that are spread over a wiki, code repositories and a data warehouse, such as why deploys slowed down last month. An internal agent can search those systems, reply in plain English and cite where each answer came from. The product used to build this agent is Claude Cowork, and the Claude Academy use case that describes the steps is titled "Build an 'Ask the Company' agent."